Novus, Pendo's product that detects and fixes usability issues in customer applications, exists to close a specific gap automatically, according to Anthropic's customer Q&A with Pendo. The Q&A says that "as teams ship faster with AI, the gap between what's deployed and what's understood grows." It also describes a division of labor: Claude handles the infrastructure, reasoning and tool routing, so Pendo's team can focus on what it knows best, which is turning real user behavior into better products.